# Decision Guide: Where an Environment Variable Secret Is Substituted

The `auth` attribute of `anthropic_beta_vault_credential`, a resource in the Anthropic Terraform provider, offers three optional nested configurations: `environment_variable`, `mcp_oauth` and `static_bearer`. With `environment_variable`, a secret is substituted into the agent's outbound requests, and two nested attributes control where that happens.

**Which part of the request?** `injection_location` answers this with two booleans.

- Set `header` to substitute the secret when the placeholder appears in a request header value.
- Set `body` to substitute it when the placeholder appears in the request body.
- Note how the defaults interact. When `header` is `true`, `body` defaults to `false`. When `body` is `true`, `header` defaults to `false`.

**Which hosts?** `networking` defines the outbound hosts on which the secret value is substituted. Its nested options are `limited` and `unrestricted`. To name specific destinations, use `limited` and fill in `allowed_hosts`, a list that holds up to 16 entries.

**Is an entry valid?** Three forms are accepted in `allowed_hosts`: a bare hostname such as `api.example.com`, an IPv4 address such as `192.0.2.1`, and a `*.` wildcard such as `*.example.com`. URLs, ports, paths and IPv6 addresses are not accepted.

This fragment of an `environment_variable` configuration chooses header substitution on two listed destinations:

```terraform
injection_location = { header = true }
networking = {
  limited = { allowed_hosts = ["api.example.com", "192.0.2.1"] }
}
```